The Descript plugin for Claude has a feature its Claude marketplace listing calls "Search and summarize." With it, the plugin finds recordings in the user's Descript drive, summarizes what was said in them, and drafts show notes from the transcript. Descript itself is a video and podcast editor that the user directs from Claude.